**Q: Who can run up my Modal costs once I deploy Anthropic's self-hosted sandbox quickstart?**

Anyone who can create a session in your workspace with the self-hosted environment's `environment_id`. The README for the Modal demo in Anthropic's claude-quickstarts repository warns that such a person "gets a Sandbox on your Modal bill" and concludes: "The environment is the unit of trust."

A self-hosted environment acts as a work queue. The webhook app, `modal_sandbox_webhook.py`, drains that queue and starts a Modal Sandbox for each claimed session, or reuses a live one. A session created with a command of this form, shown here without the README's `--initial-event` flag, is tied to your environment:

```sh
ant beta:sessions create --agent "$agent" --environment-id "$environment"
```